**What does "Japanese 99.0%" next to Claude Opus 5.6 actually measure? Is it accuracy?**

No, it's a ratio rather than raw accuracy. Anthropic reports Claude's multilingual performance as zero-shot scores (no example questions in the prompt) on Global-MMLU, a benchmark that extends the MMLU (Massive Multitask Language Understanding) test set to 42 languages. Each published figure is a percentage of the same model's English score. So 99.0% means that Claude Opus 5.6 scored 99.0% as well in Japanese as it did in English, whatever that English score was. English is the baseline, which is why it reads 100% for every model listed: Claude Fable 5.2, Claude Opus 5.6, Claude Sonnet 5.6 and Claude Haiku 5.5.